**Q: I'm totally new to Zoom development. What actually is a "Zoom App"? Is it some special native plugin format?**

A Zoom App is a web application. The Zoom Apps architecture reference in the partner-built Zoom plugin, part of Anthropic's knowledge-work-plugins GitHub repository, defines it as a web app that runs inside the embedded browser of the Zoom client. It has two parts. The frontend is your web app, built with HTML, CSS and JavaScript plus the `@zoom/appssdk` SDK, and Zoom loads it inside the client. The backend is your own server, which handles OAuth, REST API calls and business logic.